# Worked example: one counter, two Claude Code sessions

The `hello-tabs` mod is a Claude Code plugin whose pane has an **Add one** button. It saves its count in `$.store`, which outlasts a session, and draws it from `$.state`, which redraws the pane when a value that the `ui.render` hook has read is written. In this JavaScript, `atom` names a state value and gives its default, and `update` writes it.

```javascript
import { atom, read, update } from 'claude-code'

const count = atom({ plugin: 'hello-tabs', key: 'count' }, 0)

// In the Add one button
onPress: async () => {
  const saved = Number((await $.store.get('count')) ?? 0)
  await $.store.set('count', saved + 1)
  await update($, count, () => saved + 1)
}
```

The handler re-reads the store, saves the incremented number, and then updates `$.state` so the pane shows it. Follow it through two local sessions on one machine:

1. Session A starts while the stored count is 10.
2. Session B presses its own button three times, and the store reaches 13.
3. Session A presses **Add one**. Its `get` returns 13, so it saves and displays 14, a total that includes B's three presses.

Had B's write landed between A's `get` and A's `set`, that write would still have been lost, because the pair of calls is not atomic.

Now suppose the mod also saves the active tab. Giving it a separate key keeps it clear of the counter:

```javascript
await $.store.set('tab', 'two')
```

Each `set` touches only its own key, so session B saving `tab` cannot overwrite the `count` that session A wrote.